An invoicing agent visits many websites while it works, yet its accounting-service key should only ever go to the accounting service. The developer worries that a stray request could carry the key elsewhere.

In Claude Managed Agents (beta), such a key is stored as an `environment_variable` vault credential: the sandbox holds a placeholder, which is swapped for the real secret on outbound requests. The credential's `networking` object decides where that swap may happen. Setting `"type": "limited"` and listing hosts in the `allowed_hosts` array restricts substitution to those hosts. The alternative, `"type": "unrestricted"`, is for callers that reach domains that can't be enumerated in advance.

Limiting domains is strongly recommended for security, since it prevents the key from ever being shared with unauthorized hosts. The developer knows the accounting host, so `limited` is the fit.